# The Files API on a self-hosted Claude Managed Agents server

Self-hosted Claude Managed Agents runs the agent server in your own deployment. Access is requested through your Anthropic account team. If you belong to a Claude Console organization that has already been given access, you sign in to the Console and switch to that organization.

The Files API separates uploading a file from using it. A client uploads an image or a document one time, then shows it to an agent in any message by referring to the file's ID. This suits three needs: having an agent read images or documents, having an agent work on files in its sandbox and hand back results, and reusing one file across messages or sessions with no second upload.

On a self-hosted server the feature is in preview, and it starts switched off. It stays off until you provide a file store, the place where the contents of each file are kept. The store is a bucket or, when the servers run on one host, a directory.

With a store in place, clients can upload files, list them, read their metadata, and delete them. They cannot download an upload. When a message uses a file in an `image` or `document` block, the server includes that file in the session's model requests.

The server can also copy files in and out of sandboxes, using two directories:

| Direction | Path | Behavior |
|---|---|---|
| In | `/mnt/session/uploads` | A file attached as a session resource appears here, read-only |
| Out | `/mnt/session/outputs` | Clients can download what the agent writes here |

The server itself tells the agent about the outputs directory. An uploaded report and an agent's written summary are therefore treated differently: only the summary under `/mnt/session/outputs` can be downloaded.